# Five Mistaken Assumptions About Claude Managed Agents in TypeScript

Each claim below is wrong. The corrections apply to the `client.beta` Managed Agents calls in `@anthropic-ai/sdk`.

**"MCP credentials go next to the server URL."** Setup spans two objects. `mcp_servers` on `client.beta.agents.create` declares the server without auth. The credentials for that server's URL live in a vault, which the session attaches by passing `vault_ids: [vault.id]` to `client.beta.sessions.create`.

**"The agent toolset is all on or all off."** The entry has a default layer and a per-tool layer:

```typescript
{
  type: "agent_toolset_20260401",
  default_config: { enabled: true, permission_policy: { type: "auto" } },
  configs: [
    { name: "web_fetch", enabled: false },
    { name: "web_search", enabled: false },
  ],
}
```

`default_config` sets the toolset's defaults, and `configs` adjusts tools individually by name, here disabling both web tools. Under the `auto` policy a call can pause for approval; deny it when nobody is watching, and never allow every paused call.

**"An empty file list means the agent wrote nothing."** Right after `session.status_idle`, outputs may still be indexing, which takes about 1-3 seconds. Repeat `client.beta.files.list` once or twice before drawing a conclusion.

**"`f.filename` is the natural name to save under."** The filename of a listed session file is untrusted and must not serve as a path. Make a directory for the session, name the saved file by its ID, and keep the filename for logging:

```typescript
const outDir = `session_files/${session.id}`;
fs.mkdirSync(outDir, { recursive: true });
const outPath = `${outDir}/${f.id}`;
console.log(`Saved ${f.filename} to ${outPath}`);
```

**"Deleting and archiving are one call."** The SDK has a method for each, `client.beta.sessions.delete(id)` and `client.beta.sessions.archive(id)`. Both take a session ID such as `"sesn_011CZxAbc123Def456"`.